A plumber hears that his customer records will live in a spreadsheet and worries he will be trapped in it if the business grows.

The crm-autopilot skill in Anthropic's Small Business plugin tells Claude not to present this lightweight CRM as a downgrade. For most owners with no CRM, it is the first time their pipeline of deals has existed anywhere but their head. The skill's sample introduction describes the four tabs and the upkeep, then ends:

```
And it exports cleanly if you ever move to
a real CRM.
```

The skill says that last sentence matters, because owners avoid spreadsheet systems for fear of being stuck in one.